A legal operations specialist notices that an AI agent's contract summaries sometimes assert terms the contract never contains, and always with total confidence. She wants a test that catches this habit.

Box, an Intelligent Content Management platform, builds such a test into its model evaluations. Box grades the deliverables that AI agents produce, using test cases built by experts rather than actual customer content. For each task, an expert writes a rubric, a list of weighted criteria for scoring the output. The rubric includes traps that penalize a model for confidently stating something the documents don't support. Anthropic's article "How to evaluate new models: four best practices from six teams" describes the setup as part of scoring more than pass or fail. The specialist can have a contracts expert write weighted criteria and add a penalty for each unsupported claim.